# How to add compaction on demand to a Claude API application

Compaction on demand is a beta feature in which Claude summarizes older conversation turns on the server at a time the application chooses. No summarizer has to be built. The application's job is a compaction loop that requests the summary and installs it.

1. **Enable the beta.** Send the beta header `compact-2026-09-04`. The request setting for this feature is `compaction`, a top-level parameter.
2. **Pick the moment.** The application decides when to compact, and it acts on that decision by sending a request for the summary.
3. **Swap in the result.** Remove the messages that were summarized and put the returned block at the start of `messages`.
4. **Continue.** New turns follow the block.

The history changes shape like this:

```text
Before the swap:  turn 1, turn 2, ... turn 40
After the swap:   compaction block
Later:            compaction block, turn 41, turn 42, ...
```

## Repeating the loop

The third line will eventually become long as well. A conversation that opens with a compaction block is eligible for another round of on-demand compaction, so the loop can run again when the history has grown.

## Adjusting what the summary keeps

Suppose a coding agent needs, at turn 45, a list of file paths from turn 10, and the default summary left the list out. Supply a custom summarization prompt that asks for those paths. A custom prompt is a replacement for the default prompt, not an addition to it, so it should describe everything the summary needs to carry.